**Our clients send the `self-hosted-2026-12-01` beta on every request. Is that harmless if we roll self-hosted Claude Managed Agents back to 0.17?**

It isn't. A 0.17 or earlier release refuses the `self-hosted-2026-12-01` beta on environment and skill requests, so have clients stop sending it when you roll back to one of those releases.

Look for a header like this one, which is used to create a `wag` credential for workload authorization grants (WAG, the beta feature that gets each agent an OAuth access token):

```
anthropic-beta: managed-agents-2026-04-01,self-hosted-2026-12-01
```

When you give an agent access through grants, only the request that adds the `wag` credential needs `self-hosted-2026-12-01`. Releases 0.17 and earlier lack grants, so that use goes away there.